A team lead at a design firm, Yusuf, wants a quick report of which people hold the admin role in his Workspace. Before writing the filter, he needs to see what a single entry in the roster looks like.

The Claude API's List Workspace Members endpoint, a beta organization endpoint called with `GET /v1/organizations/workspaces/{workspace_id}/members`, returns members in its `data` array. The example 200 response shows one member with four fields:

```json
{
  "type": "workspace_member",
  "user_id": "user_01WxYzAbCdEfGhJkMnPqRsTu",
  "workspace_id": "wrkspc_01AbCdEfGhJkLmNpQrStUvWx",
  "workspace_role": "workspace_admin"
}
```

In this example `type` is `"workspace_member"`, the `user_id` begins with `user_`, the `workspace_id` begins with `wrkspc_`, and `workspace_role` is `"workspace_admin"`. Yusuf keeps the entries whose `workspace_role` equals `"workspace_admin"` and prints the `user_id` of each one for his report.